Applications that have AI capabilities built directly into them are called agentic apps in Anthropic's Vibecode case study, which says Vibecode is enabling its users to make them with the Claude Agent SDK. CEO Ansh Nanda stated the company's belief that vibe coders, people who build software by describing it to an AI, will push the boundary of what is possible rather than only create simple applications.